**Q: I'm reviewing a search plan that walks Claude model tiers and effort levels. Where could the method give a wrong answer?**

Look at its load-bearing assumption, which the plan should name: at a fixed effort level, quality rises with model tier. The staircase walk, which tests only cells along the acceptable-quality boundary of the model × effort grid, depends on that ordering to decide what to skip. It held in every measured pair of Claude models, but that is an observed regularity. If it bends on your workload, the walk mis-prunes, meaning it skips the wrong cells. Catching that error is part of the purpose of the registered confirm run, so make sure the plan includes one.